**Is Anthropic's sample Python loop for async tools complete enough to ship as is?**

Treat it as a starting point. Async tools on the Claude Messages API let you answer a slow call with a `tool_result` whose `status` is `"running"` and deliver the outcome later. Anthropic's reference Python loop for this feature leaves out five things to stay short:

1. Progress updates from calls that are still running.
2. User messages after the first one.
3. Handling failed requests once the SDK's own retries are used up.
4. The cases for server tools, the MCP connector and programmatic tool calling.
5. Settings such as the `thinking` parameter and `fallbacks`.

Check which of these your application depends on, and add those before you go to production.